`GET /v1/organizations/tunnels/{tunnel_id}`, the Get Tunnel endpoint of Anthropic's Admin API, fetches a single MCP tunnel in the caller's organization by ID, but it has been superseded. Its replacement is `/v1/tunnels`, which belongs to the Claude API. Because the organization-level endpoint is deprecated and will be removed after a migration window, a new integration should be written against `/v1/tunnels` from the start.